**Q: I thought the only way to choose the starting model in a 3P Claude Desktop rollout was to fill in `inferenceModels`. Is that right?**

No longer. Claude Desktop v20.24353.0 (2027-01-05) added a setting named `defaultModel` for third-party (3P) deployments. It names the model that new chats, tasks and Code sessions start on when you haven't set `inferenceModels`.

Be aware that it can replace the models that users picked for themselves, once, so some people may find that their own choice has changed. The order of the rollout matters too: update all devices before you put `defaultModel` in a device profile.